# Where a Claude Tag setting comes from: `sources.reply_mode` and `sources.model`

The Anthropic Terraform provider, which is public beta software, includes a data source named `anthropic_beta_claude_tag_slack_workspace`. It describes a Slack workspace that an organization has connected, either directly or through its Slack Enterprise Grid. Two of its read-only attributes work as a pair: `settings` holds setting values, and `sources` records, for each setting, the settings level that its value comes from.

For the `reply_mode` setting, that record is `sources.reply_mode`. It is read-only and has six nested members, each of which names a settings level:

1. `default`
2. `slack_channel`
3. `slack_default`
4. `slack_grid_channel`
5. `slack_parent_channel`
6. `slack_workspace`

The attribute `sources.model` is built the same way. It has the same six members, and each member has the same nested contents as its counterpart under `sources.reply_mode`, so one layout describes both attributes.

Not every member carries data beneath it. Under both `sources.model` and `sources.reply_mode`, the `default` and `slack_default` members have no documented nested attributes. The other four members each hold something that identifies a channel or a workspace.

The `slack_workspace` member is the one that points at a workspace. Both `sources.model.slack_workspace` and `sources.reply_mode.slack_workspace` contain one read-only String, `slack_workspace_id`. It is the workspace's identifier and begins with `slws_`, the same prefix that the data source's own `id` argument uses.